Some Enterprise organizations using inference hooks will want a request stopped whenever their policy server is unable to give Claude an answer. The default does the opposite and allows the request to proceed unchecked if the server is unreachable, errors, or misses the time limit. To reverse that, go to "Failure handling" and set "Mode" to "Block the request."